# How to keep Claude Code managed settings beside the Enterprise Admin Console

Managed settings are the Claude Code settings deployed to a computer. Keep them next to the Enterprise Admin Console only when you need something that the console can't set. Adding your organization's ID as `forceLoginOrgUUID` makes the computer follow the console too, and makes it refuse other organizations.

**1. Review what changes.** While a developer is signed in, the console's connection replaces the computer's connection, and some managed settings no longer apply. Move those into the console and fix any conflicts. The computer's restrictions and allow rules keep working together with the console settings, and its default permission mode remains in effect.

**2. Clear out Anthropic API keys.** Once `forceLoginOrgUUID` is set, Claude Code won't start a session that has `ANTHROPIC_API_KEY`, `ANTHROPIC_AUTH_TOKEN`, or `apiKeyHelper`. Ask developers to remove them, and delete `apiKeyHelper` from the managed settings if it's there. A gateway configured on the console's **Connection** page doesn't need these keys. If developers still need one, skip step 3 and name your organization in `allowedAdminConsoleOrgUUIDs`, which requires Claude Code 2.1.336 or later.

**3. Add the ID.** Turn on sign-in from Claude Code first. Then open **Organization settings > Organization and access** and copy the **Organization ID**. The **Parent organization ID** is the wrong value.

```json
{
  "forceLoginOrgUUID": "xxxxxxxx-xxxx-xxxx-xxxx-xxxxxxxxxxxx"
}
```

When the key already contains another organization's ID, keep both in a list:

```json
{
  "forceLoginOrgUUID": ["other-id", "your-id"]
}
```

Deploy the settings to your pilot developers' computers before the rest.